**Q: I assumed `/effort` and `--effort` in Claude Code were two spellings of one thing, both temporary. Am I wrong?**

They differ in how long the choice lasts. The `/effort` command saves an effort level, and it saves it per model. The `--effort` flag sets an effort level for a single session only.

So pick `/effort` when you want a model to keep a level, and `--effort` when you want a different level just once. You can also write a per-model level in `~/.claude/settings.json`:

```json
{
  "modelSettings": {
    "claude-sonnet-5": { "effortLevel": "xhigh" }
  }
}
```

That entry runs Sonnet 5 at `xhigh`, which is above its default `high` level.